Server tools and client tools are the two kinds of tools that Anthropic provides on the Claude API. A server tool executes on Anthropic's infrastructure. A client tool has a schema that Anthropic defines, while the developer's application carries out the execution. Web search is an example of the server kind, and bash is an example of the client kind. A request declares either kind in its `tools` array, the same array that holds user-defined tools.